A hotel group already reaches its reservations server and its housekeeping server from claude.ai through a Claude Enterprise MCP tunnel. This month it deploys the same tunnel to a second Kubernetes cluster and also puts a new loyalty-points MCP server behind it. The engineer wonders how many connector requests to send to the Owner.

One request is enough. The rule is one custom connector in claude.ai for each MCP server, and for another install of an existing tunnel, every server that already has a connector is skipped. Reservations and housekeeping have theirs, so only the loyalty-points server needs a new one. The engineer gives the Owner its connector URL, the authentication settings to choose, and any OAuth client ID. The second install is then tested until its own `mcp-proxy` log shows `request completed` with status `200` or `202`.